**Q: Is `append()` one insert per entry in the Claude Agent SDK for Python's `PostgresSessionStore`? And how does it read back in order?**

Each `append()` call is one statement: a multi-row `INSERT ... SELECT unnest($entries::jsonb[])` that expands the array of entries into rows of `claude_session_store`. Reading is `load()`, which runs `SELECT entry ... ORDER BY seq`. The `seq` column is a `bigserial` that orders entries within a `(project_key, session_id, subpath)` key.

`PostgresSessionStore` is a reference adapter for `SessionStore`, the protocol the SDK mirrors transcripts through, and it isn't maintained as production code. Entries come back from `jsonb` with their object keys reordered, which the contract allows, because `load()` must return deep-equal rather than byte-equal data.